**Working out retention for calls that pass through an intermediary**

To determine the terms for a model call from self-hosted Claude Managed Agents, check two things. One is the model: certain models carry a data retention requirement of their own, and it holds on every platform that offers them. The other is the provider that finally receives the call, such as the Claude API or Microsoft Foundry. That destination provider determines the terms when the server routes its calls through a model gateway.